Shutting a few specific domains out of what agents can read is possible server-wide on self-hosted Claude Managed Agents. Two caveats come with it. Search queries keep going to the search service regardless of what is blocked, and the block list can't be combined with the list in `web_tools.allowed_domains`. The domains to exclude are listed in the `web_tools.blocked_domains` setting.